Defining a specialist sub-agent in Anthropic's Agent SDK workshop (anthropics/agent-sdk-workshop) means answering four questions: when the main agent should delegate to it, what its system prompt says, which tools it can use, and which model it runs on. A translator answers them in Python as follows:

```python
"translator": AgentDefinition(
    description=(
        "Translates text between languages. Use when you need to "
        "present content in a different language than the source."
    ),
    prompt=(
        "You are a professional translator. You will receive text "
        "and a target language. Produce an accurate, natural-sounding "
        "translation. Preserve tone and register. If a term doesn't "
        "translate cleanly, use the closest equivalent and note it "
        "in brackets."
    ),
    tools=[],  # translator works from the prompt, no tools needed
    model="haiku",
),
```

Those answers are the `description`, `prompt`, `tools` and `model` fields of an `AgentDefinition`, added as an entry in `SUBAGENT_CATALOG`.